Emergent is an AI platform that aims to make building software as simple as having a conversation. The company built autonomous coding agents with Claude, Anthropic's AI model. These agents run in cloud-based development environments and work without human intervention on four kinds of task: writing code, managing databases, handling deployment and debugging issues. Anthropic describes the platform in a customer case study.